Accuracy and the ability to update a workbook dynamically are the two stated reasons for keeping typed-in results out of an Excel data pack. Every subtotal, total, ratio and derived metric has to be a formula, and hardcoding the calculated figure in its place is never allowed. Anthropic's Investment Banking plugin makes this requirement Rule 6, the last of the six essential rules in the datapack-builder skill that Claude follows when assembling such packs.